**Q: I'm reading a renewal record that came out of a claude-for-legal SaaS review. I take it `cancel_by_effective` is just the term end minus the notice period?**

Yes. The saas-msa-review skill in Anthropic's claude-for-legal repository reviews SaaS subscription agreements and hands a record to the renewal-tracker skill. In that record, `cancel_by_effective` is an ISO date calculated as `initial_term_end` minus `notice_period_days`. The relevant lines of the template are:

```yaml
initial_term_end:     [ISO date]
notice_period_days:   [integer]
cancel_by_effective:            [ISO date — initial_term_end minus notice_period_days]
price_on_renewal:     [mechanism as written]
```

The `price_on_renewal` field works differently: it records the renewal price mechanism as the contract writes it.